"I need it to condense at 100,000 tokens and hand control back so I can count. Is that two settings entries or one?" The question comes from a developer whose agent checks thousands of links on a university library's website.

One edit holds both. Threshold compaction (Messages API beta `compact-2026-01-12`) takes a `trigger`, whose only type is `input_tokens` with a `value` of at least 50,000, and `pause_after_compaction`, which pauses after the summary. With the Python SDK:

```python
TRIGGER_THRESHOLD = 100_000
n_compactions = 0

response = client.beta.messages.create(
    betas=["compact-2026-01-12"],
    model="claude-opus-5-6",
    max_tokens=16000,
    messages=messages,
    context_management={
        "edits": [
            {
                "type": "compact_20260112",
                "trigger": {"type": "input_tokens", "value": TRIGGER_THRESHOLD},
                "pause_after_compaction": True,
            }
        ]
    },
)
if response.stop_reason == "compaction":
    n_compactions += 1
```

The counter times the threshold estimates usage against a total token budget. This check misses a pause where safeguards block the summary and the stop reason is `refusal`; looking for the `compaction` block catches every pause.